A news-monitoring product has two jobs for Claude Fable 5.2: summarizing a large archive of articles in bulk, and answering analysts live. The developer priced both at the standard $8 USD input and $40 USD output per million tokens and wants to see the alternatives.

Two other rate cards apply, and Claude Fable 5.2 and Claude Mythos 5.2 share them. Batch processing, the candidate for the archive job, runs $4 USD per million input tokens and $20 USD per million output tokens, which is half the standard rates. Fast mode, the candidate for the live chat, is $16 USD per million input tokens and $80 USD per million output tokens, or double the standard rates. Fast mode applies to Messages API requests and isn't listed for every platform, so availability needs checking first.